Marisol leads a small support team at a software company. Her team keeps its customer tickets, product feedback and help articles in Featurebase, and she uses Claude for much of her daily writing. She wants to know whether the two can be linked so that Claude can be part of that support work.

The Claude marketplace has a plugin for this, called Featurebase. Its listing describes the purpose in one sentence: "Connect Claude to Featurebase for customer support, feedback, CRM, tickets, and help center workflows." CRM stands for customer relationship management. Marisol's tickets, feedback and help articles correspond to three of those five named areas.

To get it, she opens the listing at https://claude.com/marketplace/plugins/featurebase and selects "Add to Claude", a link that opens in a new tab.